The Azure portal and Azure support are the two channels for requesting a higher rate limit for Claude in Microsoft Foundry. An increase is worth considering when your application receives `429 Too Many Requests`, the error that reports an exceeded rate limit. Asking for more capacity is one of two remedies for that error, the other being exponential backoff and retry logic in your code.